Pushing to the public repository and opening pull requests against it are two actions that newly added automation may not perform in Anthropic DevRel's Claude Code playground. A change that introduces automation of either kind does not satisfy the requirement. It is the seventh and last item of the pre-flight checklist in the pull request template of anthropics/claude-code-playground, a checklist whose full version is in `_template/PREFLIGHT.md`.